On some laptops at a publishing house, a plugin's style guide file holds a single line, the path of another file, where pages of text should be. On newer installations it reads correctly. The plugin's author had used a symbolic link to avoid keeping two copies.

The plugin comes from an HTTPS-hosted plugin marketplace for Claude Desktop on 3P (third-party), in which `marketplace.json` lists plugins packaged as zip archives. How a symbolic link in an archive is handled depends on the app version. Claude Desktop 20.10192.0 or later replaces the link with a copy of the file that it points to, provided that file is in the same archive. Earlier versions replace the link with a text file that holds only the other file's path. The author rebuilds the archive with the files themselves in place of links.